Claude Opus 5.5 on the Claude API is an example of a model restricted to one version of the computer use tool, which gives Claude desktop control. It accepts only the `computer_toolset_20260801` toolset. Sending it an earlier version, meaning `computer_20251124` or `computer_20250124`, produces a 400 error. Some other models share this restriction. The accepted entry in `tools` is:

```json
{"type": "computer_toolset_20260801"}
```